`openshell-prover check` compares two policies, and the NVIDIA OpenShell quickstart for Claude Managed Agents uses it to detect a sandbox that has drifted from `policy.yaml`.

```sh
sed -e "s/SESSION_ID/$session/" -e "s/ENVIRONMENT_ID/$environment/" policy.yaml > boundary.yaml
openshell sandbox get "$sandbox" --policy-only > sandbox.yaml
openshell-prover check sandbox.yaml --boundary boundary.yaml
```

`result: within_boundary` with exit 0 means the sandbox allows nothing the file does not. `result: exceeds_boundary` names a counterexample and exits 1. Any exit code other than 0 counts as drift. The prover says nothing about what an agent did.